Luca holds the space bar in the Claude Code CLI, talks for a while, and no words appear. A colleague tells him to stop talking and watch the prompt input while he holds the key, because what shows up there identifies the problem.

In hold mode, Claude Code voice dictation records while `Space` is held down. Two symptoms are possible:

- **Spaces keep piling up.** Dictation is likely off, and `/voice hold` enables it.
- **One or two spaces appear, then nothing.** Dictation is on, but hold detection isn't triggering. It needs the terminal to send key-repeat events, so it can't recognize a held key when key-repeat is disabled at the OS level.

Luca sees two spaces and remembers turning key-repeat off. He runs `/voice tap` to switch to tap mode, which starts and stops recording with single taps and doesn't require key-repeat.